**Q: Certificates aren't my strong suit. Do I have to make my own to get MCP Tunnels running?**

No. The setup binary for MCP Tunnels (private beta) generates compliant certificates automatically through its `setup init` and `setup renew-cert` subcommands. It produces two things:

- A certificate authority (CA) using ECDSA P-256, valid for 5 years.
- A server certificate using RSA 4096-bit, valid for 90 days, with a wildcard Subject Alternative Name (SAN) that covers all of the tunnel's subdomains.

The detailed requirements for extensions, key sizes and signatures apply when an organization issues certificates through its own public key infrastructure (PKI). If the setup binary handles yours, you can skip them. The 90-day server certificate still has to be renewed before it expires, which `setup renew-cert` does.